When a machine failure has been diagnosed, the technician or planner is the person who applies the result, and no automated step changes the maintenance ticket. Nothing gets written back to a system of record; each item is handed over as a draft. These are the approval gates that Anthropic set for the breakdown-diagnosis skill, part of the Claude for Manufacturing plugin in the anthropics/claude-plugins-official repository, and they cover everything the skill has Claude produce.